Diagnosis comes before the choice of feature when a Claude Platform agent has context bloat. Ask what is consuming the tokens: tool schemas loaded before they are needed, chains of tool call roundtrips, the cost of resending identical definitions, or old tool outputs in the history. In that order, those sources correspond to tool search, programmatic tool calling, prompt caching and context editing. The four work at separate points in the pipeline, so the right pick is whichever one targets the source that was found.